Tickets, build history, and code used to be searched more manually by an engineer on Carvana's wholesale platform team. Once an AI agent in Slack took on that review, the time the team needed to reach an answer fell by 65%, according to Anthropic's case study of the online car retailer. The agent responsible for the reduction was Claude Tag.